Choosing a browser for a Claude Cowork web task comes down to where the work is. If it sits on a page already open in Chrome, under accounts already signed in, the fit is the extension that acts in the user's own browser: Claude in Chrome. If the goal is to delegate the web portion and keep working, with no installation and with tabs and logins left alone, the fit is the side-panel browser in Claude Desktop, known as the built-in browser.